# Questions from a Claude Console admin taking on Claude Enterprise

An administrator who already scripts a Claude Console organization (for building with the Claude API) may be asked to look after a Claude Enterprise organization (for using Claude apps such as claude.ai). These questions tend to come up.

**What does my program authenticate with now?**
The same family of credentials applies: Admin API keys and tokens are what a program uses to manage either kind of organization. The key type differs. A Console Admin API key, which only admins create, manages the whole Claude Console organization. An Enterprise Admin API key reaches the APIs that its scopes cover.

**Do I have to learn a new API for managing people?**
No. User management in Claude Enterprise, which means managing members and groups from code, runs through the Admin API.

**Will it manage the same things I am used to?**
Only in part. Members are common to both. In the Claude Console organization you also managed workspaces and Developer API keys through the Admin API, whereas in the Claude Enterprise organization its other object is groups.

**What is a group?**
A group connects members to custom roles. Groups belong to the parent organization, the container that a company with Claude Enterprise normally has and that holds its linked organizations. Each member also has one Claude Enterprise organization role, such as primary owner, organization owner or user.

**Which API gives me tokens and cost for the new organization?**
The Usage and Cost Analytics API does. Its reports on token usage and cost are available for Claude Enterprise organizations as well as Claude Console organizations, so the choice of API stays the same when you take on the second kind.